Rhizome AI, a Claude Marketplace plugin, lists Japanese and Chinese data among the databases that Enterprise accounts can search in English translation. For Japan's PMDA, the listing names reviews, guidance, the Japanese Pharmacopoeia and jRCT/UMIN trials. For China's NMPA/CDE, it names product reviews, CDE acceptances, guidance, regulations, announcements, consultations, clinical trials (including ChiCTR) and human genetic resources rules.